**`pause()` and `resume()` in the Zoom Cobrowse SDK**

`cobrowse.pause()` pauses screen sharing and `cobrowse.resume()` resumes it, where `cobrowse` is the Zoom Cobrowse SDK object created by `new ZoomCobrowse(config)`. The Cobrowse SDK API reference in the partner-built Zoom plugin (Anthropic's `knowledge-work-plugins` repository) shows both called without `await` and without arguments:

```javascript
cobrowse.pause();
```

```javascript
cobrowse.resume();
```

In the same reference, `startSession()` and `endSession()` are the methods that are shown with `await`.